Two small conveniences sit in an aquarium-care assistant on Claude Sonnet 5.5. The system prompt is rebuilt on each request with the tank's current temperature, and replies are converted into the app's own message class and back before being resent.

Both can break preserved thinking, the check that matches each `thinking` block's `signature` against the top-level `system` prompt, the tools and the earlier messages. A new temperature makes a different system prompt. A lossy conversion makes different messages. The request then fails, or with `drop_block` the reasoning after the edit is lost.

These are Tier 1 (Accidental) causes: a system prompt re-rendered with per-request content such as a date, a counter or live state, and drift from a round trip through an SDK or the app's domain model. Nothing about the product needs the edit, so remove it. The fix is made once.